# Troubleshooting: every message is blocked after one Inference hooks denial

**Applies to:** Claude Enterprise organizations that use Inference hooks, the feature that sends governed prompts to the organization's AI security server for a verdict before Claude runs.

## Symptom

One message is blocked by policy. The user sends a cleaned-up copy, or a harmless follow-up, and that is blocked as well.

## Cause

Each request carries the whole conversation. The denied message therefore travels again with every later message, and an AI security server that evaluates the full transcript finds the same content and denies again. The server can't repair this by stripping the offending part, because a verdict is only allow or deny. Inference hooks don't support rewriting or redacting a prompt.

## Fix

The user has to take the denied content out of what the app sends next. That includes any file that Claude would read again.

**In claude.ai, Claude Desktop or the mobile apps:**

1. Edit the denied message, or one that came before it. Don't post the corrected text as a new message.
2. On the web and in Claude Desktop, check the attachments. An edit resends the message's attachments unless they are removed.
3. Alternatively, open a new chat.

**In Claude Code:**

1. Run `/rewind`.
2. Pick the prompt that first brought the content into the session.
3. If Claude Code asks, choose **Restore conversation**.
4. The prompt returns to the input field. Edit it or clear it.

A Claude Code user who doesn't need the session's history can run `/clear` to start over.

## If the block persists

Look for a file that still comes along: an attachment kept on the edited message, or a file with the denied content that Claude reads again.